At an auction house, Claude should view lots and edit their descriptions on the cataloguing service, and nothing more. The developer's first idea is to block the dangerous verbs one by one. The Claude Tag API, which is in beta and limited to Claude Enterprise organizations, works better from the other side, because a block entry stops only the methods that it lists.

Letting just some methods through takes an allow entry, a domain entry that names the host and lists the wanted methods:

```json
{
  "match": {"hosts": ["catalogue.example.com"], "methods": ["GET", "PATCH"]},
  "action": {"type": "allow"}
}
```

The entry has one limit that the developer needs to check for. A request with another method, such as `DELETE`, still goes through if a credential or another allow entry matches it. Reviewing the other entries and credentials that cover `catalogue.example.com` is part of the job.